A value like `conv_42` can be given to the OpenTelemetry tracing of an individual Claude API call made from PHP, identifying the conversation for that call. With the Anthropic PHP SDK, the place for it is the call itself, alongside `maxTokens`, `messages` and `model` in `$client->messages->create()`. Add a `requestOptions` argument containing `openTelemetry`, and set `conversationId` within it.

```php
$message = $client->messages->create(
    maxTokens: 1024,
    messages: [['role' => 'user', 'content' => 'Draft a short greeting']],
    model: 'claude-opus-5-6',
    requestOptions: [
        'openTelemetry' => ['conversationId' => 'conv_42'],
    ],
);
```